**Which details are sent about an interrupted tool call**

A support engineer writing an internal guide wants to list what gets reported when Excel closes while Claude is running a tool. When Claude for M365 finds a leftover crash-detection record in `claude-office-inflight` that is more than 10 minutes old, it sends a usage event and counts a metric.

Both reports add the Office app that ran the call, the tool's name or its fixed label, whether an extra protection for the scripts Claude runs was on for the pane, whether the build that found the record started the call (yes, no, or unknown), and a range for the time from the call's start until discovery. The usage event alone adds the app's version, the pane's and conversation's IDs, and the exact time.

Neither includes the document's path. Their common fields describe the pane sending the report, which may be in another Office app.